# Glossary: five terms used in Claude eval output

These terms describe the files written by an eval runner built with the `/claude-api build-eval` workflow. By default, the first run writes to `.claude/hillclimb/<flow>/baseline/`.

**(case, rep) key.** The pair of an input case and its repetition number. After a crash, resume uses this key to skip whatever `results.jsonl` already contains.

**Trace.** The complete conversation for one case, stored at `traces/<id>_rep<k>.json`. The file is a JSON list, and each element is a turn of the form `{role, content, thinking?, name?, attachments?}`. A turn's `role` must be `system`, `user`, `assistant`, `tool_call` or `tool_result`.

**Errors sidecar.** The file `errors.jsonl`, which receives attempts that produced nothing to score. The causes are an API error that outlasted the retries, an exception in a tool, the per-case wall-clock ceiling, a crashed grader, or a response served by a model other than the one requested. Such attempts stay out of `results.jsonl` for two reasons. A row would occupy the (case, rep) key, so resume would never run that case again, and the score would blame the model for a plumbing fault.

**Truncated row.** A `results.jsonl` row whose `status` is `truncated` rather than `ok`, meaning the response ran into `max_tokens`. It still carries `prompt_id`, the full `prompt`, `tags`, `stop_reason` and `grade`. The report shows how many rows were truncated and computes its means without them, so a cut-off answer is not treated as a wrong one.

**`meta`.** The row field for data that must travel with a case but that nobody needs while reading a score, such as provenance IDs or an annotator's raw notes. It is carried through and never rendered. Short labels that help explain a result, such as difficulty, source, user segment or language, belong in `tags`.